**Q: What's the catch with giving Claude a zoom tool? Accuracy goes up, so what gets worse?**

Latency and token usage both rise. A zoom tool crops a region of an image on Claude's request and returns it magnified. Each call adds a model round-trip, and the zoomed image costs visual tokens. In the Claude Cookbook zoom-tool pattern the crop is scaled up to fill the model's image budget, and Claude may zoom several times for one question.

In exchange you get better accuracy on detail-bound questions, meaning those whose answer depends on something small relative to the image, such as a tiny annotation or two nearly touching lines. The recipe's Python loop also sets `max_iterations=20` on the SDK's beta `client.beta.messages.tool_runner` as a guard against runaway loops.